**Product photo in, finished Etsy listing out: which Create Listing for Etsy skill does that, and what do I get?**

That is `listing-from-photo`, a skill in the Create Listing for Etsy plugin from the Claude marketplace. It creates a complete Etsy listing from a product photo or from a few facts, so a photo is not the only possible starting point. The listing it writes has a title, 13 tags, a description and a category. There is an approval step in the sequence: the skill creates the listing first, then saves it as a draft after approval. What you end up with is a draft Etsy listing.